**Do I have to guess where Claude's thinking summary stops and the answer starts?**

*Q: My plan was to scan streamed text for a blank line and treat that as the boundary. It feels fragile. Does the Claude API mark it?*

A: It does, so no scanning is needed. A streamed response is made of content blocks, and a `content_block_start` event announces each one. The event's `content_block.type` tells you what is beginning, such as `thinking` for the summary or `text` for the answer. With the Python SDK and `display` set to `"summarized"`, print that type as a label:

```python
for event in stream:
    if event.type == "content_block_start":
        print(f"\n[{event.content_block.type}]")
```

Your output then shows `[thinking]` when the summary block opens and `[text]` when the answer opens. Claude can skip thinking, in which case `[text]` appears first.